**Displaying other participants with the Zoom Video SDK Canvas API**

To see other people's video in a Win32 app using the Zoom Video SDK, the app needs each remote user's canvas. It reaches them by calling `getSessionInfo()` on the SDK object for the session, then `getRemoteUsers()` on the session, and looping over that list by `GetCount()` and `GetItem(i)`. For every user in the list, two lines follow:

```cpp
IZoomVideoSDKCanvas* canvas = user->GetVideoCanvas();
canvas->subscribeWithView(hwnd, ZoomVideoSDKVideoAspect_Original, ZoomVideoSDKResolution_Auto);
```

From then on the SDK draws into `hwnd` without the app rendering anything. The Canvas API call that starts this is `subscribeWithView`.